Sixty hand-labeled examples sit at the top of every request that a furniture marketplace sends to Claude. They teach the model how to sort new listings into categories, and only the last few lines, the listing itself, ever change. The developer has been deleting examples to save money and time.

Prompt caching on Claude Platform addresses this without trimming. It lets the API resume from a specific prefix, meaning the opening part of a prompt, which significantly reduces processing time and cost for repetitive tasks or prompts with consistent elements. A prompt with many examples is one of four cases where it is especially useful. The others are large amounts of context or background information, repetitive tasks with consistent instructions, and long multi-turn conversations. In the Messages API, the developer opts in by adding `cache_control` to the request, at the top level or on individual blocks.